**Timeline: preparing for DocuSign delivery in job-post-builder**

The job-post-builder skill in Anthropic's small-business plugin runs in numbered phases. Its `gotchas.md` file attaches instructions to several points on the path to delivering an offer letter through DocuSign.

**Phase 1, reading the request.** Claude is to pull details such as role title, location and compensation out of the user's message, confirm them in one sentence, and ask only for fields that are genuinely missing. The skill calls for "one focused clarifying question rather than a long form." Redundant questions, the file says, break trust and slow the workflow.

**Phase 1 or the end of Phase 5, gathering candidate details.** If the user chose DocuSign delivery in Phase 1, Claude should obtain the candidate's full name and email address at one of these two points. Both must be in hand before Phase 6 begins.

**Phase 6, opening the browser.** This phase is the DocuSign flow in Chrome, and Claude is told never to enter it without both fields. The stated reason is that breaking into an open browser session to collect missing data disrupts the automation state and confuses the user.

**Immediately after reaching `https://app.docusign.com`.** Before any attempt to upload the offer letter, Claude is to look for a login screen. According to the file, DocuSign redirects unauthenticated sessions silently. Automation that skips the check tries to click UI elements that don't exist and fails mid-flow with no clear error.

**If a login prompt appears.** Claude should pause, ask the user to log in, and continue only once the user has confirmed.